**Briefing for Agency Teams: The Whatagraph Marketing Plugin**

**What it is.** The Claude marketplace lists Whatagraph Marketing as a plugin offering marketing playbooks on a user's Whatagraph data. Platforms named in the listing are Google Ads, Meta, GA4, LinkedIn and TikTok, followed by "and more".

**Claimed coverage.** According to the listing, the plugin handles daily checks, pacing, weekly reports and tracking checks. The same description adds a sweep across every client, live shareable reports, scheduled checks and approved campaign edits.

**The morning routine.** An included item called `daily-check` goes through every client's ad accounts as a morning check. It measures yesterday against the recent average. It also checks for campaigns that stopped delivering, cost per result outside range, and spend moving without results.

**Shared definitions.** The item `client-setup` exists so that every answer about a client draws on the same numbers. It creates one view of the client's marketing in Whatagraph, in which many ad accounts are rolled into one source and spend sits beside revenue or leads. ROAS (return on ad spend), CPA (cost per acquisition) or CPL (cost per lead) is defined a single time.

**Data from outside the platforms.** The connected ad platforms may not hold everything a client spends. `add-missing-data` brings outside spend, revenue, leads or plans into Whatagraph, with the stated aim that totals cover the whole budget. TV, radio, print, influencer, affiliate and retail media spend are among the kinds it names.